Section 10.1.10, "Protocol Deviations," of the template in Anthropic's clinical-trial-protocol skill (`FDA-Clinical-Protocol-Template.md`) tells authors what a protocol should say about departures from it. Plans for detecting, reviewing and reporting deviations should be described. The protocol should include a statement indicating that deviations are not allowed, unless a statement is included in the investigator agreement. Provisions for approval of deviations can also be described.